**Q: After moving to Claude Desktop v3.6556.1, the GitHub connector asks for approval whenever Claude edits an issue or a label. Why, and can I stop it?**

Claude Desktop v3.6556.1 (2026-10-22) changed `managedMcpServers` entries with `server: "github"`. Nine more write tools, among them `issue_write`, `pull_request_review_write` and `label_write`, began asking before every call. In that release you could still allow them with a `toolPolicy` key holding the tool's exact name, or with `"*"`.

`actions_run_trigger` was treated more strictly: the release made it ask before every call whatever `toolPolicy` says. `toolPolicy` can still block it, but cannot remove the prompt.

One of the nine tools changed again later. Claude Desktop v4.29.0 (2026-10-27) made `pull_request_review_write` ask regardless of `toolPolicy` as well.